**Workshops for strategists, planners and creative leads**

To show strategists, planners and creative leads how Claude could connect to the tools already in their daily work, one media agency held workshops as its four-week rollout went live. The design those staff were learning had a base and an upper layer: employee-authored skills that extend what Claude can do sat on top, and Claude Cowork sat underneath as the foundation. Anthropic's case study credits this approach to Brainlabs.